**Where the AWS session token goes in an Update Deployment call**

*I'm new to this. I have three AWS values: an access key ID, a secret access key and a session token. curl's `--user` only takes two. What do I do with the third when updating a Managed Agents deployment?*

Put it in a header named `x-amz-security-token`. For the beta Update Deployment endpoint (`POST /v1/deployments/{deployment_id}`) on Claude Platform on AWS, the access key ID and secret access key are used for SigV4 signing, AWS's way of authenticating the request, and the session token is sent alongside them:

```bash
--aws-sigv4 "aws:amz:$AWS_REGION:aws-external-anthropic" \
--user "$AWS_ACCESS_KEY_ID:$AWS_SECRET_ACCESS_KEY" \
-H "x-amz-security-token: $AWS_SESSION_TOKEN"
```

The token accompanies the signing options and does not replace them, so all three values appear in the command.